**If I host Claude Opus 4.5 on Amazon Bedrock instead, does mid-loop reasoning work without the beta?**

Switching platforms doesn't remove the requirement. Claude Opus 4.5 (`claude-opus-4-5-20251101`) and Claude Haiku 4.5 (`claude-haiku-4-5-20251001`) do interleaved thinking, meaning thinking between tool calls, only when two things are in place: extended thinking, which is deprecated, and the interleaved thinking beta. The beta header is `interleaved-thinking-2025-05-14`.

The same condition holds on every supported platform: the Claude API, Amazon Bedrock, Amazon Bedrock (bedrock-runtime), Claude Platform on AWS, Claude Models on Google Cloud (Anthropic managed and Google managed) and Microsoft Foundry. A model such as Claude Opus 5.6 gets interleaving by default on the Messages API, as part of adaptive thinking.